Seth Hain, SVP of R&D at Epic, described Claude as "functioning as part of the team, not just as an assistant" when he spoke about the company's access-to-care team. That team, which helps customers get patients scheduled with the right specialist, had built a shared Claude project. Hain said at Anthropic's "The Briefing: Enterprise Agents" that each time he asked for a status update, the reply was a link to a Claude conversation that answered his question.